**The `generate-account-plan` command in the Common Room plugin**

Anthropic's anthropics/knowledge-work-plugins repository on GitHub includes a partner-built plugin for Common Room, which connects Claude to Common Room's MCP server for sales rep workflows such as account research and call prep. One of its commands, `generate-account-plan`, produces a comprehensive strategic account plan for a single company. The user supplies a company name or a domain, as the command's front matter and opening line show:

```
---
description: Generate a comprehensive strategic account plan
argument-hint: <company name or domain>
---

Generate a comprehensive account plan for "$ARGUMENTS".
```

The command sets out five steps: full account research, stakeholder mapping, engagement analysis, supplementary web search, and synthesis into a structured account plan.

Account research comes first. Here Claude is told to follow the plugin's account-research skill to produce a complete account overview, and to pull every available signal of three kinds. First-party signals come from the product, second-party signals come from the community, and third-party signals indicate intent. Alongside those signals, Claude gathers CRM data, scores and research from RoomieAI, one of the research sources that the plugin draws on.

One instruction covers the whole plan: "Ground every insight in actual data. Flag explicitly when data is thin or unavailable." A statement in the plan therefore has to rest on data that was retrieved, and a gap in the data is supposed to be named openly in the output.